**Why a Claude Code session got a title after planning**

A Claude Code session that you never named can end up with a title reflecting the work Claude proposed. That title is generated from the plan, and it is assigned at the moment you accept the plan at plan mode's approval prompt. Plan mode is the permission mode in which Claude researches and writes a plan before starting. Sessions that you named yourself beforehand are left alone by this plan-based titling.